**Q: Does commerce-agents have any docs beyond the README? I need to figure out how our inventory and catalog systems would plug in.**

It does. The `docs/` directory of the anthropics/commerce-agents repository has three files. For your question, read `backends.md`, which covers mapping a deployment's own systems onto the agents. The other two are `safety.md`, which sets out the enforced rules, and `deployment.md`, which covers other platforms. `safety.md` lists each rule with its module and the paths it applies to, along with what a deployment adds first. That last part matters before going live, since the examples have no authentication.